**Decision guide: Should your company apply to offer a product on the Claude Marketplace?**

The Claude Marketplace features Claude-powered tools for enterprise customers. These four questions help a company decide whether to apply as a partner, meaning a company that offers its solution there.

**1. Do you want to sell or to buy?** The partner waitlist is for companies that want to offer a solution. If your organization wants to purchase through the Marketplace instead, use the separate "Request to buy" option.

**2. Is your product powered by Claude?** Anthropic's invitation goes to companies that are building a product on Claude, and the tools featured in the Marketplace are Claude-powered.

**3. Is it designed for enterprise customers?** Anthropic describes the partners it seeks as "companies building Claude-powered products designed for the security, scale, and compliance needs of enterprise customers." Compare your product's design against each of those three needs.

**4. Do you understand how buyers pay?** Organizations can put part of their existing Anthropic commitment toward solutions from Anthropic's customers. The stated aims are simpler procurement and consolidated AI spend for the purchasing organization.

**If the Marketplace fits, the process runs in this order:**

1. Register your interest to join the partner waitlist, which is how a company applies.
2. Wait for Anthropic's team to follow up.
3. Discuss your eligibility and the next steps with that team.